A logistics firm reaches Claude through Amazon Bedrock (bedrock-runtime). Its dispatch assistant runs on Claude Sonnet 4.6 all shift, and a brittle script currently deletes the oldest messages when the chat gets long.

Threshold compaction can replace the script, since it summarizes older context once input tokens reach a trigger. On bedrock-runtime the feature is in beta, and the Messages API is the only API listed; Managed Agents doesn't appear. Supported models are:

- Claude Fable 5.2, 5.1 and 5
- Claude Mythos 5.2 and 5.1
- Claude Opus 5.6, 5.5, 5, 4.8, 4.7 and 4.6
- Claude Sonnet 5.6, 5.5, 5 and 4.6
- Claude Haiku 5.5

Sonnet 4.6 qualifies, so the firm adds a `compact_20260112` edit to `context_management.edits` and sends the `compact-2026-01-12` beta header. Claude Mythos 5 and Claude Mythos Preview are absent from the bedrock-runtime list.